`client.beta.sessions.events.list` lets Python code confirm what a Claude Managed Agents (beta) session was seeded with. It is needed because the create response leaves out the `initial_events` sent at creation. With `seeded_session` as the created session:

```python
for event in client.beta.sessions.events.list(seeded_session.id):
    if event.type == "user.message":
        for block in event.content:
            if block.type == "text":
                print(f"Seeded event: {block.text}")
```

The loop selects `user.message` events and prints the text of their `text` blocks. Most session samples require changes on Amazon Bedrock.